# How to Fix Three Build and Launch Failures in a Zoom Video SDK Windows Project

The partner-built Zoom plugin in Anthropic's `anthropics/knowledge-work-plugins` repository includes a troubleshooting guide for Zoom Video SDK on Windows. Three of the problems it covers stop an application before any session code runs: one at compile time, one at link time and one at launch.

**Step 1: Complete the delegate class.** A delegate is the class that receives SDK callbacks, derived from `IZoomVideoSDKDelegate`. If any of its methods is missing, the build fails with "Cannot instantiate abstract class". The guide's fix is to implement all 80+ methods, and its example gives them empty bodies:

```cpp
class MyDelegate : public IZoomVideoSDKDelegate {
    void onSessionJoin() override { }
    void onSessionLeave() override { }
    void onError(ZoomVideoSDKErrors, int) override { }
    // ... all 80+ methods
};
```

**Step 2: Link the library.** "Unresolved external symbol" means that `sdk.lib` has not been linked. Two linker settings resolve it:

- Additional Library Directories: `$(SolutionDir)SDK\lib`
- Additional Dependencies: `sdk.lib`

**Step 3: Put the DLLs next to the executable.** A project can build and still fail at runtime with "DLL not found". The cause is that the SDK DLLs are absent from the executable's directory. Copy every DLL from `SDK\bin\` to the output directory. A post-build event can do the copying:

```cmd
xcopy /Y /D "$(SolutionDir)SDK\bin\*.*" "$(OutDir)"
```

The two SDK folders play different roles: the linker is pointed at `SDK\lib`, while the contents of `SDK\bin\` are copied out for the running program.